"Set benchmarks for the progress that matters to you" is the final section of AI Fluency for Scientists (beta) on Claude Academy. It holds that new models come out often and that their public scores say little about one's own work. Learners build a repeatable benchmark of their own, so they can tell in minutes whether a new model is better at their work, and they decide in advance what they will do when it is.